Luis tests software for a company building a clinic-branded Android app in which patients see a doctor over Zoom. The interface plan is settled, and he is asking what else his test plan should treat as a firm requirement.

He can take two items from the partner-built Zoom plugin for Claude, found in the anthropics/knowledge-work-plugins GitHub repository. Its Android Meeting SDK skill has a scenario for a branded healthcare consult, and the last point there reads: "Enforce strict permission and foreground-service handling." The two areas named are the app's handling of permissions and its handling of foreground services, and the wording asks for enforcement. This point sits alongside the scenario's interface advice, which is to start from the default UI for reliability and phase in custom UI. Luis can therefore list permissions and foreground services as separate headings in his plan.